Parallel cloud threads in a Claude Code project (public beta on Pro, Max, Ultra, Team, and Enterprise plans) already have separate copies of the code: every thread gets a cloud sandbox with its own clones and uses a branch of its own. For local Claude Code sessions, a different mechanism supplies a separate working copy of the repository per session. It is called a worktree, and cloud threads can do without it.